# How to start a Claude Managed Agents session and collect its output

A session in Claude Managed Agents is one running instance of an agent inside an environment. These steps take it from creation to delivered files.

1. **Create the session.** The create call accepts `agent` (an id string, a pinned object or an overrides object), `environment_id`, `title`, `vault_ids[]`, `resources[]`, `initial_events[]` and `budget`. Creation provisions the sandbox, and without `initial_events` the session starts `idle`.

2. **Attach resources in that same call.** `resources[]` takes three types: `memory_store`, `file` and `github_repository`. Memory stores and repositories can be attached only at creation. A repository's token can be rotated afterwards, but mounting another repository means starting a new session. Files are more flexible and can be added or removed on a running session.

3. **Open the event stream.** Events arrive over SSE, and only those produced after the stream opens are delivered, so connect before sending anything:

```
/v1/sessions/:id/events/stream?beta=true
```

4. **Send an event to begin the work.** Alternatively, the create call can carry `initial_events`, up to 50 `user.message` or `user.define_outcome` events, and the session is then created already `running`.

5. **Recover from a dropped connection.** Open the stream again, list past events to seed a set of seen IDs, then tail live events and skip the ones already seen. History lives at the path below and can be filtered with `types[]=`:

```
/v1/sessions/:id/events
```

6. **Fetch the deliverables.** By convention the agent writes its outputs to `/mnt/session/outputs/`. Retrieve them through the Files API, scoping the request with `?scope_id=<session_id>`.